Lead scores, lifecycle stages, CRM properties and list membership can each shape an email sequence. Scores inform how recipients are segmented and when they exit, lifecycle stages guide the messaging for each segment, and CRM properties or list membership serve as the basis for enrollment triggers. Claude is told to apply them this way when a CRM or marketing automation tool like HubSpot or Marketo is connected, under the email-sequence skill of Anthropic's Marketing plugin.